One of a logistics company's long-running agents ran up an unusual bill overnight, and the platform engineer wants to find the exact run and what started it.

His agents run on Claude Managed Agents, so the Claude API's Get Cost By Dimension endpoint (`GET /v1/organizations/analytics/cost`) has the dimensions he needs. It is in beta and requires the `anthropic-beta: analytics-usage-cost-2026-08-24` header, plus an Admin API key or a key with the `read:analytics` scope.

- `group_by[]=session_id` shows the session that incurred the usage.
- `group_by[]=environment_id` shows the environment the session ran in.
- `group_by[]=deployment_id` shows the deployment that started the session.

Each field appears under a row's `group` and is populated only when he groups by it. All three are null for usage outside a managed session. A null `deployment_id` has a second meaning: it also covers sessions that no deployment started.